Sofia is about to record a Claude Code demo for a conference talk and doesn't want a rating prompt interrupting it. Her company runs Claude Code on Amazon Bedrock, and nobody has configured survey behavior.

When the `feedbackSurveyRate` setting is unset, Claude Code shows the session quality survey at a rate that Anthropic sets remotely. Amazon Bedrock, Google Cloud's Agent Platform and Microsoft Foundry don't receive remote configuration, so on those platforms Claude Code uses its built-in rate of `0.005`. That is the probability applying to Sofia's eligible sessions.

For the recording she needs no settings change. Setting the environment variable `CLAUDE_CODE_DISABLE_FEEDBACK_SURVEY` to `1` turns the survey off for one session, whatever rate `feedbackSurveyRate` holds:

```bash
CLAUDE_CODE_DISABLE_FEEDBACK_SURVEY=1 claude
```